**Matching on response enums in the Claude API Rust SDK**

A Messages response in the `anthropic` crate (in beta) exposes two values that Rust code normally handles with `match`: the reason the reply ended and the kind of each content block.

The first is `message.stop_reason`, matched against variants of `StopReason` wrapped in `Some`. Two cases deserve their own arms. `Refusal` means the request was declined, and `message.stop_details` is the field to read next. `MaxTokens` means the reply was cut off, and the remedy is a higher `max_tokens`.

```rust
use anthropic::types::messages::StopReason;

match message.stop_reason {
    Some(StopReason::Refusal) => eprintln!("Refused: {:?}", message.stop_details),
    Some(StopReason::MaxTokens) => eprintln!("Cut off: raise max_tokens"),
    _ => println!("{}", message.text()),
}
```

The second value is each entry of `message.content`, a `ContentBlock`. Extended thinking arrives in `ContentBlock::Thinking`, whose `thinking` field holds the reasoning, and the answer arrives in `ContentBlock::Text`, whose `text` field holds the words for the user.

```rust
use anthropic::types::messages::ContentBlock;

for block in &message.content {
    match block {
        ContentBlock::Thinking(block) => println!("Thinking: {}", block.thinking),
        ContentBlock::Text(block) => println!("Response: {}", block.text),
        _ => {}
    }
}
```

That final `_ => {}` arm is mandatory even in a program that names every variant it knows about, since the Claude API can introduce new block variants.

How thinking is displayed is chosen on the request side. Summarized thinking comes from passing `ThinkingConfigAdaptive::new().display(ThinkingDisplayMode::Summarized)` to the `thinking` setter. Both of those types live in `anthropic::types::messages`, and each model has its own list of accepted thinking settings.